**Q: I've heard that a Claude plugin's installation setting is all or nothing for the entire organization. We want it for one team only. Are we stuck?**

You aren't. The Claude platform's beta organization Plugins API lets an organization-owned Plugin's installation setting target either the whole organization or one RBAC Group. Set Plugin Installation Setting creates or changes the setting for a target, and Remove Plugin Installation Setting uses the same path with a different method:

```
POST   /v1/organizations/plugins/{plugin_id}/installation_settings/{target}
DELETE /v1/organizations/plugins/{plugin_id}/installation_settings/{target}
```

The `DELETE` call removes the Plugin's own installation setting for that target, whether the target is the organization or a single RBAC Group.